**Give me the complete list: what can trigger `invalid credential` in an MCP tunnel client on Claude Enterprise?**

There are five causes, each with its own fix:

1. The connect token belongs to another tunnel. Replace the connect token, and revoke the old one only if no install on that other tunnel uses it.
2. Your tunnel ID differs from the tunnel's page in claude.ai. Correct the wrong tunnel domain or ID.
3. The tunnel is archived. Archiving is permanent, so create a new tunnel.
4. It's a research preview tunnel for chart 2 or earlier, marked "This is a beta tunnel". Follow the upgrade from research preview.
5. Your plan or compliance configuration rules out tunnels. Contact your Anthropic account team.

Only the first cause calls for a new connect token.